A bike-share operator's maintenance tool stores one true-or-false "succeeded" flag after its agent sorts a season of repair tickets in bulk. Jobs that were halted on purpose get logged as failures.

In Claude Managed Agents (beta), a dynamic workflow run (a multi-thread job for work with many pieces) ends with a `workflow_run.status_ended` event whose `result` is a union on `type`, with three shapes:

```
{"type": "completed"}
{"type": "error", "error": {"type": ..., "message": ...}}
{"type": "stopped"}
```

The tool should switch on `result.type` first. `completed` means the workflow finished, which is not a sign that the work passed. `stopped` means the agent stopped the run or the session was archived, without saying which. `error` means the run couldn't finish, and only that shape has `result.error`; the event has no top-level `error` field. The set of types can grow, so an unknown one counts as a run that ended some other way.